**`client.beta.sessions.create()` across SDKs**

`client.beta.sessions.create()` creates a session in Claude Managed Agents (beta), and the session takes the place of an agent loop you wrote yourself. Go uses `client.Beta.Sessions.New()`, C# uses `client.Beta.Sessions.Create()`, Java and Rust use `client.beta().sessions().create()`, and PHP uses `$client->beta->sessions->create()`. The CLI command is `ant beta:sessions create`, and the HTTP request is `POST /v1/sessions`. This Python example references an agent and an environment created earlier:

```python
session = client.beta.sessions.create(
    agent={"type": "agent", "id": agent.id, "version": agent.version},
    environment_id=environment.id,
)
```